**Which SDK class to catch for a `402` or `403`**

When the Claude API refuses a linked billing request (a Claude Platform OAuth beta feature) with a `403`, the Anthropic SDK raises `PermissionDeniedError` in Python and TypeScript. Ruby names it `Anthropic::Errors::PermissionDeniedError`, Java and PHP use `PermissionDeniedException`, and C# uses `AnthropicForbiddenException`. A `402` maps to `PaymentRequiredError` in Python and TypeScript, `Anthropic::Errors::PaymentRequiredError` in Ruby, `PaymentRequiredException` in Java and PHP, and `AnthropicPaymentRequiredException` in C#. Go has no class per status: both statuses arrive as `*anthropic.Error`, whose `StatusCode` tells them apart.